A catering company's menu-planning chat writes each conversation to its database when the client says goodbye. Some saved records are the full, uncondensed history, even though the logs show a summary request going out one turn earlier.

The Python app uses background compaction, the beta Claude API pattern (`compact-2026-09-04`, select models) that produces a summary while the chat continues. It looks for a finished summary only at the start of a turn, so a request still running when the loop ends is never collected. The fix goes after the loop, before saving or continuing the conversation:

```python
if pending is not None:
    swap_in(history, pending.result(), sent)
executor.shutdown()
```

`pending` is the `Future` for the compaction request, and the program waits here for its result. `swap_in` puts the summary in place of the first `sent` messages when `stop_reason` is `"compaction"`. The `ThreadPoolExecutor` is then shut down.